Chioma's product launch one-pager is approved, and three people want it three ways. The sales lead asks for slides, the print shop takes PDFs, and a teammate works in Canva.

She doesn't have to rebuild it, because Claude Design exports in several formats. While viewing her project, she uses the "Export" button in the upper right corner and chooses from:

- Download as .zip
- Export as PDF
- Export as PPTX
- Export to Google Slides
- Export as standalone HTML

The same button sends a design to other tools: Adobe Experience Manager, Adobe for Creativity, Adobe Journey Optimizer, Base44, Canva, Gamma, HubSpot, Hyperframes, Lovable, Miro, Netlify, Replit, v0, Vercel, and Wix.

Chioma picks PPTX or Google Slides for sales, PDF for the printer, and Canva for her teammate.